A minute or more can pass between creating an end customer's profile and its arrival on one of Claude's cloud platforms. Lazy creation, where an app makes the user profile only as the customer sends a first message, runs into that lag. Moving the creation call into the signup flow gives the profile time to get there. The platform with this delay is Claude Models on Google Cloud (Google managed).